**Comparison: which anthropics/claude-code-playground rules have carve-outs**

The pre-flight checklist for the GitHub repository anthropics/claude-code-playground, `_template/PREFLIGHT.md`, treats exceptions differently from one item to the next. Four items show the range.

| Item | Requirement | Exception or alternative |
|---|---|---|
| Naming | The entry's own name and its folder name contain no Anthropic trademark (for example "Claude") and no third-party trademark or product name. | Fixed parent directories are ignored, such as `claude-code/` or the model folder under `launch-demos/`. |
| File headers | Each code file opens with a `Copyright <year> Anthropic PBC` line and an `SPDX-License-Identifier: Apache-2.0` line in that file type's comment syntax. | The lines follow a shebang line if there is one. Formats lacking comment syntax, JSON among them, are exempt. |
| Dependency licenses | The README's Dependencies table lists every runtime and build dependency, or says "None", and the licenses are permissive: MIT, Apache-2.0, BSD, ISC or similar. | GPL, AGPL, non-commercial, custom or unclear terms are flagged in the pull request for review. |
| Models | Only publicly available models are involved, and no unreleased model or feature is used or mentioned. | The entry may be re-run on public models instead of having been built on them. |

The naming and header items define cases that fall outside the rule altogether. The license item handles the unusual case by sending it to review through the pull request. The model item gives two ways to comply, building on public models or re-running on them, and either way the entry that lands leaves unreleased models and features out.